**The export that stopped at 100 projects**

Farid's nightly export for a hospital supplier always contains exactly 100 chat projects, though staff have created far more. His script makes one request and quits.

The Get Chat Project Usage endpoint of the Claude API, available to Claude Enterprise organizations with a `read:analytics` API key, returns results in pages, 100 per page by default. Each response carries `next_page`, an opaque cursor string. To get the following page, Farid passes that string as the `page` query parameter of the next request:

```bash
curl "https://api.anthropic.com/v1/organizations/analytics/apps/chat/projects?page=$NEXT_PAGE" \
    -H 'anthropic-version: 2026-10-21' \
    -H "Authorization: Bearer $ANTHROPIC_API_KEY"
```

Here `NEXT_PAGE` holds the previous response's `next_page` value. He repeats the step until `next_page` comes back null, which means no more results remain. The `limit` parameter sets page size anywhere from 1 to 1000.